**Q: Is MCP locked to one particular way of sending data between client and server? Someone told me it's tied to a single channel.**

It isn't tied to one. The Model Context Protocol (MCP) has a transport-agnostic communication system, meaning the protocol does not depend on one specific transport, the channel that carries data between the two sides. MCP clients and MCP servers communicate by exchanging messages, and the protocol has message types that are used between them. When learning MCP, the message types are what to understand about client-server communication, since the system is not bound to a particular transport. Claude Academy's course "Introduction to Model Context Protocol" covers both the transport-agnostic design and those message types.